Priya runs a small logistics team whose infrastructure lives in AWS. She wants to define a reusable Claude assistant for shipment questions and needs to know the smallest request that Amazon Bedrock will accept.

Claude Managed Agents on Amazon Bedrock has a beta Create Agent endpoint for this: `POST /anthropic/v1/agents`. The `anthropic-version` and `anthropic-beta` headers are both optional. Three body fields are required: `execution_identity` (an IAM role in her account), `model` (an inference profile ID) and `name`.

```json
{
  "execution_identity": {"type": "aws_role", "role_arn": "<role ARN>"},
  "model": "us.anthropic.claude-sonnet-5-5",
  "name": "Shipment helper"
}
```

Priya can leave out `description`, `mcp_servers`, `metadata`, `multiagent`, `skills` and `system`, since each of them is optional, and so is `tools`. She must send the request while signed in as an IAM role, because only such a caller can create an agent.